Remote Control in Claude Code depends on a claude.ai login. If you haven't signed in yet, run `claude` and use `/login`. Two similar commands react differently when no eligible login exists:

```bash
claude remote-control     # exits with an error
claude --remote-control   # starts an interactive session, Remote Control off
```

The subcommand form stops outright, whereas the flag form still opens a session but leaves Remote Control disabled. API keys are not supported for this feature.